# Decision Guide: Will the Computer Use Demo Take My Change?

The file `computer-use-demo/CONTRIBUTING.md`, in Anthropic's anthropics/claude-quickstarts repository on GitHub, outlines how to contribute to the Computer Use Demo quickstart. The questions below sort a change under its policy.

**Does the change fix a bug, or correct something wrong in the documentation?** Such contributions are always welcome.

**Is it a feature addition, a refactor, or a documentation update that goes past correctness?** The policy calls these major changes, and acceptance is at the sole determination of the maintainers.

**Do you have more than one major change?** Split them, because each major change must arrive in its own Pull Request.

**Is the change a new feature?** Expect assessment under these criteria:

- Adherence to coding standards
- Ease of use as a reference implementation
- User experience
- Applicability to a wide audience of developers
- Minimization of third-party dependencies
- Does not promote a product or service

**Are you unsure how the policy applies, or do you want to talk over a feature?** Open a GitHub issue. In that discussion and every other interaction, the code of conduct asks you to be respectful and constructive, in support of a welcoming and inclusive environment.

**Is the pull request ready for review?** Documentation should be updated as needed, and new functionality should have tests. Four checks must pass: all tests, Ruff linting, type checking, and the pre-commit hooks. Once they do, request review from the maintainers and address the feedback that they give.